**When a Claude Code background session's process restarts, does everything it launched die with it?**

Only some of it. For background sessions in agent view (research preview), a process stop or restart affects each kind of work differently:

- Background shell commands and background subagents that Claude started in the session carry over to the session's next process.
- Running monitors stop along with the process.
- Shell commands that a subagent started also stop.
- A dynamic workflow continues only when Claude relaunches it.

So who started a shell command matters: Claude's own background command survives by default, while a subagent's command does not.